A law firm's billing system tracks everything by client-matter number, and its developer has been asked to make the firm's Claude Enterprise spend line up with those numbers. Before scheduling the work, she needs to know whether her organization can use the programmatic route at all.

The route in question is the Admin API for project tags. A project tag is a label on a claude.ai project that lets reports total usage and cost by a code the organization already uses. This API is in beta and limited to eligible Claude Enterprise organizations, so being on Claude Enterprise doesn't settle the question alone.

She can find out in the Claude Help Center article "Track spend by cost code with project tags", at https://support.claude.com/en/articles/18251257-track-spend-by-cost-code-with-project-tags. If the firm is eligible, it already has access, with nothing to turn on.